A Claude Agent SDK app might want shell commands, network requests, and similar actions judged by a model classifier that allows or blocks each one it reviews. That behavior belongs to the `auto` permission mode. A different goal is having Claude spend the session exploring and working out a plan, and the planning mode that serves it is `plan`. Both are values for `permission_mode` in Python or `permissionMode` in TypeScript.